An app built from Claude with the Bubble MCP (beta) runs on Bubble, the visual app builder behind the plugin. Bubble's Claude marketplace listing says this leaves no separate database, login system or host for the user to set up. It lists four things as included: user accounts, privacy rules that control who sees what, hosting, and security.